The browser half of a Claude chat app can display a reply live while holding no API key. With the TypeScript SDK, the server makes the streaming request and hands the stream on, and the page turns the response body back into a stream object. One caution applies: Claude's thinking and its tool calls are forwarded together with the answer, so when users shouldn't see them, the server sends only the text instead. The two calls are `new Response(stream.toReadableStream())` on the server and `MessageStream.fromReadableStream(res.body!)` in the browser.

```typescript
// server side, where stream comes from client.messages.stream({...})
return new Response(stream.toReadableStream());

// browser side, where res is the HTTP response
const messageStream = MessageStream.fromReadableStream(res.body!);
```